No installation and no API key are needed to connect Claude to Chatbase, the AI customer support platform. What is needed is a Chatbase account, used to sign in over OAuth 2.1. The setup is this light because the Chatbase connector is a remote MCP server. Besides Claude itself, the same server can be used from Claude Code or from any other MCP client.